Claude Code Action, the GitHub Action at anthropics/claude-code-action, comes with an FAQ whose first best practice is to "Always specify permissions explicitly" in the workflow file. In a GitHub Actions workflow these are declared in a `permissions` block. The same FAQ gives this block for workflows that use the default GitHub App authentication, where `id-token: write` must be added so that the Claude GitHub app can function:

```yaml
permissions:
  contents: read
  id-token: write # Required for OIDC authentication
```